A solar installer's proposal generator should store three things after each automated check: the verdict, the reviewer's comments and the tokens consumed. Its developer has been estimating tokens from text length.

One event in Claude Managed Agents (beta) holds all three. When a proposal runs as an outcome, a grader evaluates it against a rubric, and `span.outcome_evaluation_end` closes each evaluation cycle. The verdict is in `result`, the grader's text is in `explanation`, and the counts are in `usage`:

```json
"usage": {
  "input_tokens": 2400,
  "output_tokens": 350,
  "cache_creation_input_tokens": 0,
  "cache_read_input_tokens": 1800
}
```

The handler must allow for two triggers. The event is emitted after the grader finishes evaluating one iteration, and also when the session is interrupted while an outcome is active. In the second case `result` is `interrupted`, so the row should not be stored as a pass or a revision request.